**Briefing: detecting changes to a memory without fetching its content**

*Subject.* This briefing covers the `anthropic_beta_memory` resource of the Anthropic Terraform provider, which is in public beta. The resource manages a memory, a text document at a path inside a memory store.

*Background.* A memory's `content` is UTF-8 text of up to 100 kB (102,400 bytes), and it can also be empty if the memory was created with `""`. The text is not present in every response: `content` is `null` when the response uses `view=basic`.

*What is always available.* Two read-only attributes are set regardless of `view`, and they allow changes to be detected without fetching the text:

- `content_size_bytes` is the size of the content in UTF-8 bytes.
- `content_sha256` is the SHA-256 digest of the UTF-8 content bytes, given as 64 lowercase hex characters.

*Using the digest.* The server does not normalize content, so a client can hash its own copy and get the same value. Comparing the two digests is a staleness check. The locally computed hash can also serve as the value of a `content_sha256` precondition on an update.

*When and by whom.* The read-only `updated_at` gives the time of the last change, and `created_at` gives the time of creation, both in RFC 3339 format. To learn who made the last change, read `created_by` on the memory version that `memory_version_id` references, which is the version holding the current content.